When a Pixeltable pipeline fails or goes stale, the problem can be diagnosed through inspection with the command-line interface (CLI) and validation with the software development kit (SDK). The Pixeltable plugin in the Claude marketplace on claude.com assigns that diagnostic work to one of its two specialist agents, the Debugger.